An integration with Zoom Phone depends on some account-level setup that is worth checking before any deep debugging begins. Licenses for Zoom Phone need to be assigned, someone needs admin access to the Phone settings, and, if SMS is required, the 10DLC/SMS setup needs to be finished. Those three checks form step 1, the product prerequisites step, of the Zoom Phone preflight runbook that ships in the phone skill of the Zoom plugin for Claude, a partner-built plugin in the knowledge-work-plugins repository.